An operations lead at an investment bank is writing onboarding notes for new hires. Before recommending a way to keep tabs on live transactions with Claude, she wants to know what happens in what order, from the first data entry to the finished file.

The deal-tracker skill, in the investment-banking plugin of Anthropic's anthropics/financial-services repository, sets out a workflow of five steps:

1. Deal Setup records the basic details of each deal.
2. Milestone Tracking follows key milestones per deal.
3. Action Items keeps a running task list across all deals.
4. Weekly Deal Review generates a summary for weekly team meetings.
5. Output delivers an Excel workbook, with an optional Markdown summary.

Her notes can follow the same sequence, beginning with setup and ending with the workbook.